**Authentication, memory and listing: three symptoms with one explanation**

A worker's Console environment key is refused, a session on a self-hosted environment cannot attach a memory store, and a call to list work fails while the other work endpoints succeed. Each of these is expected on Claude Platform on AWS. For credentials, switch to an AWS-Console API key plus `AnthropicSelfHostedEnvironmentAccess`, or to IAM/SigV4. The failing call is the unsupported `GET /v1/environments/{id}/work`. All three limits belong to the self-hosted sandboxes beta on that platform.